`resources/agents/00-naive.agent.yaml` defines the baseline agent in Anthropic's Eval-Driven Agent Development workshop, meaning the starting version of the Claude Managed Agent that generates slide decks. The workshop iterates that agent in rounds, and files numbered 01 to 04 define the agent for each round. The repository layout lists it like this:

```
resources/
  agents/00-naive.agent.yaml       baseline agent (and 01-04 for each round)
```